**Claude Platform OAuth URLs: which host, which paths?**

Claude Platform OAuth (beta) has four endpoints, all on `auth.claude.com`:

| Purpose | URL |
| --- | --- |
| Authorization (the approval page) | `https://auth.claude.com/oauth/authorize` |
| Pushed authorization request (PAR) | `https://auth.claude.com/v1/oauth/par` |
| Token | `https://auth.claude.com/v1/oauth/token` |
| Revocation | `https://auth.claude.com/v1/oauth/revoke` |

Notice that the authorization path has no `/v1` prefix, while the other three do. A second host is involved as well: requests for user profiles, and requests that bill a customer, are Claude API calls and go to `https://api.anthropic.com`. So the OAuth steps use one host and the API traffic uses the other.